Putting a URL into a user message is how a client makes that address fetchable after the fetch tool has refused it in self-hosted Claude Managed Agents. The step is needed because the tool doesn't accept URLs from everywhere: it limits itself to URLs from certain sources. You can recognize the situation by the tool and its error, which are `web_fetch` and `url_not_in_prior_context`. When that error appears, the client sends the URL, and no server setting is part of this fix.